From 64 days to 32 days: that was the reported drop in development time for a new leadership program once AI helped with planning the curriculum and creating the content. Anthropic's customer case study says the halved schedule came while still maintaining high quality standards. The program was developed by a team at Quantium, the consultancy that adopted Claude across the company.